**After a production incident**

Once something has gone wrong in production, a team that uses Claude Code wants a lasting test for that failure. The job goes to the team that owned the incident: it writes a prompt and the checks that an acceptable run must pass. That case is then kept in the suite as a regression test. Claude Academy's AI-native SDLC playbook applies the rule to every production incident, as part of continuous evals in CI.